**Q: I'm new to tool use. My Claude Haiku 4.5 agent has a thinking budget set, and it reasons at the start, but I see no thinking after the tool results come back. What am I missing?**

You need a beta. With extended thinking (thinking type `"enabled"` and a fixed `budget_tokens`), thinking between tool calls, known as interleaving, happens only with the `interleaved-thinking-2025-05-14` beta. Claude Haiku 4.5 interleaves when you send it, and so does Claude Opus 4.5. The beta has the same effect on four older models, where a platform still serves them: Claude Sonnet 4.5, Claude Opus 4.1, Claude Opus 4, and Claude Sonnet 4. Add the beta to your Claude API requests to let Claude Haiku 4.5 think between calls.